**Q: I figured I could create the connect token for our Claude Enterprise MCP tunnel today and come back to read it off the page when we deploy. Fine?**

That won't work, because the connect token is shown once. Copy it at the moment of creation.

An Owner creates it on the tunnel's page in claude.ai: under **Connect tokens**, click **Create connect token**, enter a name, and select a lifetime under **Expires in**. Record when it expires so that you can track the date.

Guard the copy carefully. Any tunnel client that connects with this token can receive any request for the tunnel. Send it to the engineer through your organization's secrets manager.